**Q: No naming convention here yet. What will new TRES Finance rollup rules be called?**

When an organization has no clear existing pattern, the `tres-rollup-rules` skill in the TRES Finance plugin for Claude Code defaults to this format and appends ` (<interval>)`:

```
<wallet name> - <asset symbol> - <direction> <fees label>
```

The fees label comes from the rule's `fees` setting:

- `fees: ONLY` becomes `fees`
- `fees: INCLUDE` becomes `include fees`
- `fees: EXCLUDE` becomes `exclude fees`

The skill's own example is `EVM Exec Wallet 1 - ETH - outflow fees (monthly)`. When a single discriminating filter, such as a known method, defines the rule, it is folded into the name, as in `… - LP exits (daily)`.